Once a plugin has two versions with identical files, neither copy can be removed alone, since the Claude Plugins API cannot delete a single version. That outcome follows from repeating a failed Create a plugin or Create a version request whose first attempt was in fact stored. The safeguard is the caller's own check: determine from the response whether the upload landed before trying again. Passing an `Idempotency-Key` is not an option on any endpoint.